**What a `.claudemcpcontent.com` value is**

A string such as `c3d80a4ed901ee05b21755a88273b4a4.claudemcpcontent.com` is derived from an MCP server's URL, in this case `https://example.com/mcp`. To build one, hash the server URL with SHA-256, keep the first 32 characters of the hex digest, and append `.claudemcpcontent.com`. The result is the sandbox origin that Claude serves an MCP App (a server's interactive UI) from, and it goes in the resource's `_meta.ui.domain` field. Hosts other than Claude use formats of their own.